Priya runs the internal help desk at a mid-sized logistics firm. She spends most of her day working with Claude, and she keeps switching to another window whenever she needs to check an employee's request or find an answer her team has already written down. Her team uses Risotto, and she wonders whether Claude can reach it.

The Claude marketplace lists a Risotto plugin at claude.com/marketplace/plugins/risotto. Its one-line summary reads "Run Risotto tools and search tickets and knowledge," which covers both of Priya's needs: finding requests and finding written answers. It also lets her run Risotto's own tools from Claude. To get it, she opens that marketplace page and selects "Add to Claude," a link that opens in a new tab.